An engineer reviewing Claude Opus 5 for a project may want to see its safety evaluations as well as its limits and prices. Figures such as the May 2026 reliable knowledge cutoff or the $5 per million input tokens describe the model's specifications and say nothing about those evaluations. The safety evaluations have their own write-up, published at https://www.anthropic.com/claude-opus-5-system-card under the name of the Claude Opus 5 system card.